**SDK thread helper: async results are replayed unchanged**

The thread helper in the Claude SDK manages message threads, the Messages API beta that stores a conversation briefly on the server. When it replays a conversation, it leaves async tool results untouched. Both kinds are covered: a running result, sent while a call is still in progress, and a late result, sent in a later request with the call's output. Each is resent as you originally sent it.